# Welcome note for a developer joining a desktop automation project

Hi, and welcome. Here is what to know about the Claude Platform feature we build on before you open the repository.

We use the computer use tool. It lets Claude look at a desktop through screenshots and drive it with mouse and keyboard, without someone steering each step. Anthropic defines the tool, and our side runs it, which is why it is called a client toolset. Please don't plan work around hosting it in Claude Managed Agents, where it isn't currently available.

The declaration in a Messages API request is short. This object goes in the `tools` array:

```json
{"type": "computer_toolset_20260801"}
```

That one line unlocks 17 member tools, each a single action. You will see `screenshot`, `left_click`, `type` and `zoom` among them.

For prototypes, you have options besides writing the call handling by hand. Both the TypeScript SDK and the Python SDK include a computer toolset class for `computer_toolset_20260801`. It is in beta, so keep that in mind when you depend on it. A partner's integration is another starting point.

Customers will ask about their cloud. Computer use is stable on the Claude API, Claude Platform on AWS, Amazon Bedrock, Amazon Bedrock (bedrock-runtime), Microsoft Foundry and both the Google managed and Anthropic managed offerings of Claude Models on Google Cloud. Accepted tool versions differ by model.

One habit to pick up early: when a ticket describes work done entirely inside webpages, propose the browser use tool. Its member tools read and act on the page itself, and nobody has to provision a full desktop.